When a team changes its seats, the amount of Claude API credit it receives each month can change too, because the amount is worked out again at every deposit from whichever seats the plan holds then. This recalculation applies to the pooled monthly API credits of the Claude Team plan, a single balance that covers all seats and is limited to $500.